**Q: New to tool use. Claude asked for three tools in one reply. Do I send a separate message for each result as it finishes?**

No, gather them into one message. In the Claude API, every `tool_use` block gets exactly one `tool_result` block, and all of those results travel together in the next user message. This holds whether you ran the calls concurrently, sequentially, or with a mix. Each result names its call through `tool_use_id`, set to the `id` of the matching `tool_use` block. In Python, with `outputs` being your own dictionary of tool outputs keyed by call ID:

```python
tool_uses = [block for block in response.content if block.type == "tool_use"]
tool_results = [
    {"type": "tool_result", "tool_use_id": t.id, "content": outputs[t.id]}
    for t in tool_uses
]
messages.extend([
    {"role": "assistant", "content": response.content},
    {"role": "user", "content": tool_results},
])
```

Three calls therefore produce three results in one user message.